`get_latent_representation` is the method that the scvi-tools skill calls on a trained resolVI model to obtain its spatially-aware latent representation. The skill belongs to the Bio-Research plugin in anthropics/knowledge-work-plugins, and resolVI is its spatial gene expression model, found in `scvi.external`. The skill's spatial transcriptomics reference stores the result in `adata.obsm["X_resolVI"]`, builds neighbors on it, runs UMAP and Leiden clustering at resolution 0.5 with scanpy (`sc`), and plots the clusters spatially with squidpy (`sq`).

```python
adata.obsm["X_resolVI"] = model.get_latent_representation(adata)

sc.pp.neighbors(adata, use_rep="X_resolVI")
sc.tl.umap(adata)
sc.tl.leiden(adata, resolution=0.5)

sq.pl.spatial_scatter(adata, color="leiden")
```